**Q: Our LLM gateway exposes Claude under custom model names. Where do I tell the Claude Office add-in about them? I can't find the env var.**

You are thinking of Claude Code, where custom model names are configurable through environment variables. The Claude Office add-ins for Excel, PowerPoint, Word, and Outlook get them another way. When the add-in manifest uses `gateway_api_format: anthropic`, which is the default format, custom model names are taken from your gateway's model list, which the add-in reads with `GET /v1/models` at sign-in and each time the pane loads. Outlook offers only the listed models that it supports. With the `bedrock` and `vertex` formats, the add-in uses a built-in model list and doesn't call `GET /v1/models`.